The `financial-statements` skill in Anthropic's finance plugin has a fallback for when no data source is connected. It tells Claude to suggest connecting an ERP or data warehouse so that data can be pulled automatically, or else pasting trial balance data, uploading a spreadsheet or providing income statement data. Claude is then to ask the user for current-period revenue and expense data by account or category, comparison data (prior period, prior year and/or budget), and any known adjustments or reclassifications.